Crossing 100,000 prompt tokens multiplies every per-token rate by five on Claude Haiku 5.5 in the Claude API. Measured in dollars per million tokens, input goes from $0.10 to $0.50 and output from $0.50 to $2.50. Prompt caching follows the same pattern: 5-minute cache writes rise from $0.125 to $0.625, 1-hour cache writes from $0.20 to $1, and cache reads from $0.01 to $0.05. A prompt of up to 100,000 tokens stays at the lower Haiku 5.5 figures.